Setting `type` to `agent_toolset_20260401` in a `tools` entry adds the built-in toolset when an agent is created in Claude Managed Agents (beta). The default is opt-out: every tool in the set starts enabled, namely `bash`, `read`, `write`, `edit`, `glob`, `grep`, `web_fetch` and `web_search`, and a developer disables the unwanted ones through the `configs` array. Amazon Bedrock is the exception, because web fetch and web search are not available on that platform.

```json
{ "type": "agent_toolset_20260401" }
```